**A colleague finished the Claude Haiku 4.5 to 5.5 migration and shared her checklist. My service runs Claude Haiku 3. Can I just reuse her list?**

Use it, then add to it. Everything required when leaving Claude Haiku 4.5 is also required when leaving Claude Haiku 3.5 or Claude Haiku 3 for Claude Haiku 5.5. Your older starting point brings extra work in your Messages API code. Handle two stop reasons, `refusal` and `model_context_window_exceeded`, and review your prompts. If the service uses tools, also move `code_execution_20250522` to `code_execution_20250825` or later, move the text editor tool to `text_editor_20250728`, and allow for trailing newlines wherever you match tool call string parameters exactly.